RIA Sign, a Claude marketplace plugin for electronic signing via WhatsApp, includes eight tools for drafting, uploading and sending documents: `analyze_contract`, `generate_contract`, `request_upload_url`, `upload_file`, `send_document`, `send_contract_text`, `send_structured_contract` and `send_template`. Sending a document with RIA Sign dispatches real WhatsApp messages to the people who are to sign it.